Restoring `budget_tokens`, the fixed budget of extended thinking, changes a Claude API request's thinking settings, and those settings are part of the cached prompt. On Claude Opus 4.6 and Claude Sonnet 4.6, where this rollback from adaptive thinking is possible, the next request therefore misses the prompt cache. The same thing happens in the forward direction: the first request after switching to adaptive thinking is also a miss. Extended thinking is deprecated on both models, and the budget should be restored between turns.